**`Error creating worktree: Failed to fetch PR/MR #<number>` on a new laptop**

Running `claude --worktree "#1234"` exits with this error. Plain git normally asks for my key passphrase, but Claude Code didn't ask anything. Fix?

The fetch Claude Code performs for a pull request or merge request worktree never stops for terminal input. If git or ssh needs a password, a key passphrase, or your confirmation of an unfamiliar SSH host, the fetch fails and Claude Code exits with that message.

Do two things before retrying:

1. Load your key into `ssh-agent`, since a key held by the agent works.
2. Run `git fetch` manually one time so that a new host gets recorded.

Then run the `--worktree` command again.